An engineer's release-notes bot runs on Claude Managed Agents (beta). His Python client answers custom tools, the functions it runs itself, without trouble. After he added an MCP server for the issue tracker, calls began pausing for approval with no prompt appearing.

The simple custom tool streaming loop matches only `agent.custom_tool_use` among tool events. Built-in tool calls (`agent.tool_use`) and MCP tool calls (`agent.mcp_tool_use`) that pause for approval need their own `ask` branch added to the loop. That branch asks the user and sends the decision:

```python
client.beta.sessions.events.send(
    session.id,
    events=[
        {
            "type": "user.tool_confirmation",
            "tool_use_id": event.id,
            "result": "allow" if approved else "deny",
        },
    ],
)
```

Here `event` is the paused call and `approved` is the person's answer. If nobody is watching the run, the answer should be `deny`; answering `allow` to every paused call is never the right default.